A scope in Claude Tag, the second generation of the Claude app in Slack, is a level that Claude's settings can target. There are three. The broadest is all of Slack, represented by the **Slack** page, which is the organization-wide root. The middle level is one Slack workspace. The narrowest is one channel, and that channel can be public or private.